`response_format.json_schema.description` is ignored by the OpenAI SDK compatibility layer, Anthropic's way of calling the Claude API from OpenAI SDK code. Text placed in that field has no effect. The working location is one level deeper: a `description` inside `schema`. A developer migrating a request should move the wording there, and should keep `response_format` as `json_schema` with `strict: true`, since the layer answers any other value with a 400 error.